`client.user_profiles.create()` in the Claude API Python SDK creates a user profile, the record that lets Anthropic tell one end customer's traffic apart from the rest of your organization's. The returned object carries the new `uprof_` ID in `profile.id`. This call registers a company that buys API access from you, so it sets `access_type` to `passthrough`:

```python
client = anthropic.Anthropic()

profile = client.user_profiles.create(
    access_type="passthrough",
    external_user_details={"reference_id": "cust-8f2a1c", "country": "US"},
)

print(profile.id)
```

For an end customer who uses your product, omit `access_type`, and the profile gets the default type, `application`.